**Step 3: Generate implementation with Claude Code**

"Generate implementation with Claude Code" is Step 3 of the test-driven development example in Anthropic's guide "Scaling agentic coding across your organization". By this step the tests for a user authentication system have been written and run, and the implementation is produced from them. The guide shows this command:

```
claude-code --task "Implement the AuthSystem class to pass all the existing tests. Focus on security best practices for password hashing and JWT token management."
```

Claude Code's response in the example is the file `auth_system.py`.